`data.enforcement_action_id` identifies the restriction or ban in a user profile event (Claude API organization webhooks beta, delivery not live) and starts with `enac_`. Beside it, `data.id` is the profile's ID, while the top-level `id` identifies the event. The payload includes neither the profile nor the action.

```json
{
  "type": "event",
  "id": "whe_4f2a9c1e7b3d5a8f0e6c2b9d1a7f3e5c",
  "created_at": "2026-10-15T17:02:41Z",
  "data": {
    "type": "user_profile.enforcement_action_opened",
    "id": "uprof_011CZkZCu8hGbp5mYRQgUmz9",
    "enforcement_action_id": "enac_011CZkZEq4TnWb7xLfRgPm2v",
    "organization_id": "org_011CZkZBj9RsYd3wNcHvKq6t"
  }
}
```